A film production company counts blocked Claude requests per crew member, keyed on email address. The counter crashes whenever a call arrives with no email.

The service receives Inference hooks prompt frames, which Anthropic sends to a Claude Enterprise organization's AI security server before inference. Their `actor` object names the principal that the request is attributed to:

```json
"actor": {
  "type": "user",
  "id": "user_01AbCdEfGhIjKlMnOpQrStUv",
  "email_address": "alice@example.com",
  "groups": [{ "name": "Finance" }]
}
```

The object is discriminated on `type`, shown here as `"user"`. For a per-person count, `id` is the suitable key: it is a tagged identifier that stays stable across requests for the same account. It doesn't remove the need for null handling, though. Each of `id`, `email_address`, and `groups` can be null, so the counter needs a bucket for unattributed requests.